**Which `networkPolicy` values does the MCP tunnel Helm chart have, and which ones do I fill in myself?**

Anthropic's chart for MCP tunnels (research preview on Claude Platform) treats the two directions differently. Ingress to the proxy pod is denied out of the box, because `networkPolicy.ingress.enabled: true` is the default. Egress restriction is optional and involves three values:

- `networkPolicy.egress.enabled: true` turns it on.
- `networkPolicy.egress.mcpServers` is the one you populate, with pod label selectors or CIDR ranges that cover your upstream MCP servers.
- `networkPolicy.egress.cloudflaredEgressCIDRs` separately allows egress from cloudflared to the tunnel edge.

On a running release, edit `values.yaml` and apply the change with `helm upgrade`, passing `--version` and `-f values.yaml`.